"Would we be excited to have this person on the team?" is the question that Anthropic's small-business plugin wants interviewers to answer when making a hiring decision. Asking only "Did they clear the bar?" is treated as insufficient. This framing is the decision framework within the Debrief Guide, the post-interview instructions that close the interview guide recommended by the plugin's job-post-builder skill.